**What the Claude Enterprise retention setting cannot do: separate data**

The retention setting in Claude Enterprise determines how long conversation content is kept before deletion, across the whole organization. It does not separate one part of a company's data from another. When part of the data must be fully separated from the rest, adjusting retention is the wrong tool, and the matter should be handled as a decision about whether to set up a separate organization.